**A simulator that predicts the wrong outcome**

Support engineers at a shipping label service use a home-made tool that answers "will Claude's request to this host go through?" It walks the rules from channel to workspace to wider levels, and for one host its answer is wrong.

The tool models the order of precedence for Claude Tag domain entries. In an Anthropic-hosted environment, Agent Proxy checks Bundles attached to the Slack channel, then the workspace, then Slack defaults, then wider levels such as the organization. An entry can have its own priority, which changes its place in that order.

The Claude Tag API (beta, Claude Enterprise organizations only) can't set this priority and doesn't show it. Such an entry is read-only, so updates and deletes return `400` with `domain_read_only`. The simulator should flag its prediction as uncertain whenever a matching entry has `read_only` set to `true`.